**Want streaming, high effort and a 64K token budget for a refactor-planning agent. What does that call look like in Python?**

Use the beta streaming method in the Anthropic Python SDK, with `effort` and `task_budget` side by side in `output_config`:

```python
client = anthropic.Anthropic()

with client.beta.messages.stream(
    model="claude-opus-5-6",
    max_tokens=128000,
    output_config={
        "effort": "high",
        "task_budget": {"type": "tokens", "total": 64000},
    },
    messages=[
        {"role": "user", "content": "Review the codebase and propose a refactor plan."}
    ],
    betas=["task-budgets-2026-03-13"],
) as stream:
    response = stream.get_final_message()

print(response.usage)
```

The task budget, a beta feature, gives `claude-opus-5-6` an advisory 64,000 tokens for the whole agentic loop, and the `betas` entry turns it on. `stream.get_final_message()` returns the final message. You can print `response.usage` afterward, but it contains no `task_budget` information.